His prototype went over well with test users, and the founder of a freight-quoting startup wants to know what changes next. In Anthropic's Founder's Playbook, the Idea stage is followed by the MVP stage, and the founder's guiding question changes with it. Until now he was asking "Is this worth building?" From here the question becomes "What exactly should we build first?" The guide says AI's primary role shifts at the same point, from research partner to construction crew. It also describes what reaching the end of the Idea stage means for a founder like him: "you're not betting on a hunch; you're executing against evidence."